**Two pages, one set of numbers**

A reviewer who sees one variant mean in `report.html` and a different one on an extra dashboard cannot tell which to trust. The hillclimb tooling of the `claude-api` skill avoids this by having the extra page copy the report builder's arithmetic: average a case over its status-ok reps only, then average over cases. A case with three ok reps therefore weighs the same as a case with one. For the case-level scores themselves, the page relies on what the builder wrote to `trajectory/scores.tsv`, falling back to an identical calculation from `results.jsonl` when there is no `node` or `bun` to run the builder.